**A gene annotation step that stalls on a laptop**

Working on his own laptop, a bioinformatician wants Claude to run an RNA analysis that mixes R libraries with a few Python tools, and one step depends on GO.db.

Claude Science in Claude can run code on his own computer, where Claude can use Python and R with common packages. R downloads the first time he uses it. Claude can also install other Python, conda, CRAN, and Bioconductor packages that the task needs. Code on his computer can download packages when **Use the internet while making files** is on; some accounts label it **Allow network egress**, and an Owner controls it on Team and Enterprise plans.

The GO.db step is the exception. Bioconductor data packages, such as GO.db, don't work on your own computer yet.